**Peeking at a reply in progress**

Noor's travel-planner app saves a draft every few seconds on a timer. She wants the timer to grab whatever Claude has produced so far, without maintaining a separate copy of the reply.

The `MessageStream` returned by `anthropic.messages.stream()` in the Anthropic TypeScript SDK exposes its state directly. `.currentMessage` returns the current state of the message being accumulated, or `undefined` if there is no such message, so her timer checks for that first. Two fields sit beside it: `.messages` is a mutable array of all messages in the conversation, and `.controller` is the underlying `AbortController`, whose `.abort()` is equivalent to calling `.abort()` on the stream.

```ts
import Anthropic from '@anthropic-ai/sdk';

const anthropic = new Anthropic();

const stream = anthropic.messages.stream({
  model: 'claude-sonnet-5-6',
  max_tokens: 1024,
  messages: [{ role: 'user', content: 'Plan three days in Lisbon.' }],
});

const timer = setInterval(() => {
  const draft = stream.currentMessage;
  if (draft !== undefined) console.log(draft);
}, 3000);

stream.on('end', () => clearInterval(timer));
```